Managed Agents on Claude Platform keeps adaptive thinking always on. Adaptive thinking is the mode in which Claude determines, for each request, whether to think and for how long, with no token budget set by the developer. The Messages API differs: there adaptive thinking is a default, and `thinking: {"type": "disabled"}` can turn it off on models that accept that value.